**Q: As I understand it, the sample verifier subagent in Anthropic's SDLC playbook only reports problems and leaves the code alone. Have I got that right?**

Yes. The example in Anthropic's AI-native SDLC playbook (August 21, 2026) ends with an explicit instruction not to fix anything. A subagent is a scoped helper inside a Claude Code session, and this one lives at `.claude/agents/verifier.md`:

```
---
name: verifier
description: Runs the app and checks the change works before the session
  reports done
tools: Bash, Read
---
Start the app with make run. Exercise the changed behavior and the two
nearest neighboring flows. Report what you ran, what you saw, and any
behavior that does not match plan.md. Do not fix anything; report only.
```

Its tools are Bash and Read. It starts the app with `make run`, tries the changed behavior plus the two nearest neighboring flows, and reports what it ran, what it saw, and any mismatch with plan.md.